**Q: I heard you can have Claude question you before it builds anything. Is that really a recommended pattern?**

It is. "A field guide to Claude Fable 5," published on claude.com on July 6, 2026, calls the pattern "interviews." The author says that even after sufficient brainstorming, unknowns (gaps between what Claude has been told and what the work requires) likely remain, so the author asks Claude to interview them about any unknowns or ambiguities. The advice is to give Claude context about your problem to guide its questions. The article's example prompt is: "Interview me one question at a time about anything ambiguous, prioritize questions where my answer would change the architecture."